It is nine at night, the brief is due tomorrow, and Sofia Lindqvist is tempted to paste three paragraphs from Claude's discovery analysis straight into her statement of facts. The paragraphs read well and are full of document numbers, dates and quoted emails from a licensing dispute.

She should stop and verify first. Claude is excellent at identifying patterns and organizing information across hundreds of documents, but it accelerates a lawyer's review process and does not replace it. Before Claude's analysis goes into a brief, a filing or a client communication, three checks are needed:

1. The cited document numbers match the discovery index.
2. The dates align with the case timeline.
3. The quotes are accurate.

Sofia opens her index and the underlying documents, works through each citation in the paragraphs, and only then moves the text into the brief.